A developer who asks for a pull request at the end of `/claude-api hillclimb` finds a written summary of the tuning results in the PR description. A developer who wants no PR gets the same summary as a markdown file. In both cases `report.html`, the artifact with per-case detail on the Claude-powered app's eval, is still delivered alongside it. This summary is the short text report, one of the closing deliverables of the loop.